**Q: I've done plenty of prompt engineering for text. Does vision in Claude need a different toolkit, or does any of it carry over?**

It carries over directly. The Claude Academy course on Claude with Google Cloud's Vertex AI says that you can dramatically improve the accuracy of Claude's image analysis with the same techniques you use for text, and it names three:

- Provide detailed guidelines and analysis steps.
- Use one-shot or multi-shot examples, meaning one or several worked examples included in the prompt.
- Break complex tasks into smaller steps.

For a counting task, that could mean spelling out a counting method or showing a sample image with its correct count before the target image. For a property assessment from a satellite photo, it means listing each thing to examine in order instead of asking for a score.